**Deciding whether information belongs in Claude without a lawyer at hand**

Nonprofit staff don't need legal training to make a quick call on borderline data. They can picture a coworker coming across the material and ask whether that would sit well with them. If it wouldn't, there are two options: omit the material from Claude, or remove whatever identifies people before entering it. Claude Academy's tutorial for nonprofits on Team and Enterprise plans words the check as "would I be comfortable if a colleague saw this in a shared project?"